Developers of a browser extension for saving recipes merge many small changes a day. They want feedback within moments of submitting code, but they also want a careful look before each store release, and one configuration cannot seem to satisfy both wishes.

Claude Opus 5 supports splitting the work in two. Its code review accuracy holds at lower settings of the effort parameter, which controls how much the model thinks, and `low` and `medium` use a fraction of the tokens and latency of higher levels. That allows a fast pass at review time at lower effort, followed by a more thorough pass later, such as before the release. The team's own evals should confirm which level keeps quality.

In either pass, avoid wording like "only report high-severity issues," which Claude Opus 5 might take literally and report less; request all findings and filter separately.